Endpoints, identities, sessions, prompts, and files are the five things spanned by a typed analytics graph that links Claude to live endpoint telemetry from an organization. The Origin plugin's listing in the Claude marketplace on claude.com describes this graph and names Origin Analytics as what makes the connection.